Nothing changes on a Claude Tag Bundle when an organization that can't add entries sends a replacement list with one new repository and three old ones omitted. The three stay, and the new one isn't added. There is no partial application in the Claude Tag API, a beta for Claude Enterprise organizations only: for organizations with restricted changes, a request that adds and removes at once is refused whole.